**`private_key_jwt` in the Claude apps gateway**

`private_key_jwt` names the certificate client authentication method that Claude Code 2.1.284 (September 28, 2026) added to the Claude apps gateway. It applied to the connection between the gateway and its identity provider. The method was meant for identity providers that issue certificate credentials instead of client secrets.